A keep-alive is a request that refreshes the 5-minute prompt cache so that it survives a pause; Anthropic sent these with `max_tokens: 1`. On Claude Opus 5.5 in September 2026, with 5% and 10% of turns paused, keep-alives cost 8% to 18% less than the 1-hour cache setting: 8% to 13% less at `medium`, the model's default effort, and 10% to 18% less at `high`. With a pause before every turn they cost more, by 4% to 6% at 6 minutes, 9% to 10% at 20 minutes, and 56% to 58% at 45 minutes.